**At what point does an ineligible organization get rejected?** *I'm designing onboarding and planned to catch every bad case at the link step.*

The link step catches only some cases. In Linked billing (beta, part of Claude Platform OAuth), a customer links their Claude organization to your OAuth app so that you can bill Claude API requests to them. The two ineligible types fail differently:

- An organization with only a Claude subscription can't link your app at all.
- An organization billed through a cloud marketplace (AWS, Google Cloud, or Azure) is refused either when it tries to link or on every request you bill to it.

A completed link therefore doesn't prove that a marketplace-billed organization can be billed, and your back end has to handle refusals at request time too.